`/mnt/memory/` is the parent directory for memory stores in a self-hosted Claude Managed Agents sandbox (beta), and only the store directories inside it, such as `/mnt/memory/user-preferences/`, are synced. Other paths under it aren't scratch space. The worker's file tools refuse any write aimed at them. A shell command may still put files there, but the worker never syncs those files to any store.